When Claude, working in a Slack channel through Claude Tag, tries to call a host that nothing has permitted, the request never arrives. A host becomes reachable in three ways: it is among a credential's allowed websites, it is an allowed domain for that channel, or the environment running the sessions permits it through its network access setting. This behavior is called default-deny. It governs outbound traffic from channel sandboxes in Anthropic-hosted environments, with git operations and GitHub API requests handled separately.